**Shouldn't the Helm chart address match my install's name? I renamed ours, edited the address, and now MCP tunnel setup complains about chart versions.**

The address follows the chart version. Chart 3 has `tunnel` in its address, and chart 2 has `mcp-tunnel` in its address whatever your install is called. The error `this release runs chart 2.x, and this is chart 3.x` leaves you two choices for your Claude Enterprise tunnel. To move to chart 3, follow the upgrade from research preview with a new `values.yaml`. To remain on chart 2, go back to the address with `mcp-tunnel` and leave `tunnel.connectTokenSecret` out of your values, then run setup again.